**Should my agent check users' login tokens?**

*I was planning to pass each user's token into my Claude Agent SDK container and have the agent verify it before doing any work. It seemed like the simplest design, since everything stays in one place.*

Move that check out of the agent. For a hosted Claude Agent SDK deployment, inbound authentication belongs at a gateway, a service placed in front of the agent container that client requests pass through first. The gateway confirms who the caller is and forwards requests that have passed. The agent should receive these pre-authenticated requests, and it should not be the component that validates user tokens.